**Having Claude Code respond to outside events while you are away**

If a webhook fires, or someone writes on Discord or Telegram, Claude Code can react even though you have stepped away. For that to happen, the event has to be delivered into the session as a message. An MCP (Model Context Protocol) server can do the delivering, and a server that pushes messages this way is acting as a channel.